**I'd assumed that forcing Claude into a rigid format makes the model perform worse. Doesn't Anthropic admit structured outputs has that trade-off?**

Anthropic says the opposite. Its November 14, 2025 announcement of structured outputs on the Claude Developer Platform, then in public beta for Claude Sonnet 4.5 and Opus 4.1, states that the feature guarantees a response matches the exact structure the developer defines "without any impact to model performance." The company's reason for offering it concerns production systems: for developers building applications and agents, a single error in data formatting can cause cascading failures. Guaranteeing the structure of the response is how Anthropic says the feature solves that problem.